**Before turning on fixes from the pull request review crew in CI**

A team adding Anthropic's pr-review-crew quickstart to CI is advised to hold off on the crew's fixes at first. The crew of Claude agents leaves one comment per pull request, with a risk rating and a fix for each proven bug, and the quickstart's README recommends that each of those comments be read before fixes are switched on. The settings a repository needs are listed in `ci/README.md`. The recommended starting point for this first period is called observe mode.